Calling `client.organization.invites.create` from the Anthropic Python SDK sends a Claude Enterprise invitation email through the Admin API and returns the invite. The example below invites a member in the `managed` role and names one group, which is assigned on acceptance. It needs an Enterprise Admin API key with both `write:members` and `write:rbac_groups`. The returned object exposes `id`, `status` and the server-assigned `expires_at`.

```python
client = anthropic.Anthropic()

invite = client.organization.invites.create(
    email="newhire@example.com",
    role="managed",
    rbac_group_ids=["rbac_group_01UvWxYzAbCdEfGhIjKlMn"],
)

print(f"id: {invite.id}")
print(f"status: {invite.status}")
print(f"expires_at: {invite.expires_at}")
```